Eighteen tools prefixed `shop.` and a single tool named `account.profile` add up to 19 in total. Five of the `shop.` names mention collections: `shop.collections`, `shop.preview_collection`, `shop.publish_collection`, `shop.unpublish_collection` and `shop.update_collection`. Two mention the cart: `shop.cart` and `shop.update_cart`. The remaining eleven are `shop.browse`, `shop.choose_product`, `shop.open_link`, `shop.orders`, `shop.pick_design`, `shop.products`, `shop.proposals`, `shop.propose`, `shop.report_feedback`, `shop.round_status` and `shop.set_destination`. Together they form the tool list of Merch Maker, the custom merch design plugin on the Claude marketplace.